A machine learning engineer needs a way to keep checking whether the model in her company's product is still a good choice as alternatives appear. Augment Code's practice is one approach. According to Anthropic's case study, Augment, which builds AI development tools on Claude through Google Cloud, regularly tests the models that are available. The testing is done by contractors who work on real-world code tasks. The case study says Claude consistently performed well in these tests; it names no specific version in that statement, though co-founder Scott Dietzen singled out Sonnet when praising Claude's code abilities. Two features of the method carry over directly: the evaluation is repeated regularly, and it uses people doing realistic coding work.